`CMA_STORE__CREDENTIALS_ENCRYPTION_KEY` is the database setting that supplies the encryption key for a self-hosted Claude Managed Agents server. Set it when you upgrade from release 0.14.0 or earlier, because the newer server needs a key to start. A deployment that had no encryption key has one more step after the upgrade, since its stored credentials don't work until you run this command:

```bash
cma-server reseal
```